**Can one Claude Managed Agents agent have the built-in tools and the GitHub MCP tools together? Also, it's reviewing code, so I'd rather it had no web search or fetch.**

Yes to both. Put two entries in `tools`: `agent_toolset_20260401` for the built-in tools and an `mcp_toolset` for the GitHub MCP server. The built-in entry accepts a `configs` list, where `web_search` and `web_fetch` can each be switched off. In Python:

```python
tools=[
    {
        "type": "agent_toolset_20260401",
        "configs": [
            {"name": "web_search", "enabled": False},
            {"name": "web_fetch", "enabled": False},
        ],
    },
    {"type": "mcp_toolset", "mcp_server_name": "github"},
]
```

Pass that list to `client.beta.agents.create`. The same agent also needs a server named `github` in `mcp_servers`, with type `url` and the address `https://api.githubcopilot.com/mcp/`. Claude Managed Agents is a beta feature.